A developer building a warehouse restocking assistant notices that the agent asks for an inventory lookup, but her Python client sits waiting for the session to pause and never answers. Her session on Claude Managed Agents (beta in the SDK) was created with async tools, which let the agent keep working while calls run, so a pause may never come.

The handler should act on each tool-use event when it arrives. It watches `agent.tool_use`, `agent.mcp_tool_use` and `agent.custom_tool_use`, and branches on `evaluated_permission`: `"ask"` starts an approval thread, `"allow"` on a custom tool (one her own code executes) starts a worker thread, and `"deny"` runs nothing.

```python
if event.type in ("agent.tool_use", "agent.mcp_tool_use", "agent.custom_tool_use"):
    is_custom = event.type == "agent.custom_tool_use"
    if event.evaluated_permission == "ask":
        threading.Thread(target=confirm, args=(event,), daemon=True).start()
    elif event.evaluated_permission == "allow" and is_custom:
        threading.Thread(target=run, args=(event,)).start()
```

Here `confirm` and `run` are her own functions for deciding on a call and executing it.